**Q: I'm about to write my own HTML cleaner for the pages Claude pulls in for a competitor-news digest. Before I start, is that already handled somewhere on the platform?**

Try dynamic filtering in Claude's web fetch tool first. It keeps boilerplate from fetched pages out of the context, so that material isn't billed as input tokens. For fetched web content this is the input-token lever to reach for, and it follows the general principle of sending the model only what the task needs. After adopting it, check results against your eval, because spend is judged per completed task and smaller input doesn't automatically mean a cheaper one. Since it changes your `tools` configuration, apply it to new conversations where you can, as a conversation already in flight restarts its prompt cache.